# Anthropic's directory and its two kinds of listing

The directory at claude.ai/directory is the catalog of plugins and connectors that Anthropic maintains and that people browse from inside Claude. A developer on any paid Claude plan can submit to it. No partner program has to accept the developer first, but Anthropic checks every submission before listing it.

Claude Marketplace, at claude.com/marketplace, is the website for browsing plugins, connectors, partner products, and service partners. It takes no submissions of its own. A developer who arrives there looking for a way to submit uses the directory instead.

## Plugin bundles

The main submission type is the plugin bundle. It is a single listing for a plugin folder, and that folder can hold skills, commands, agents, hooks, and MCP server references in any combination. The directory lists it as one plugin with all of its components. A bundle comes from a GitHub repository, and the repository has to be public before the listing goes live.

## MCP connectors

The second type is the MCP connector: one remote MCP server that people connect to from the directory in order to reach the developer's app or data. The developer supplies the server's URL. Unlike a bundle, a connector needs no repository.

## Where skills fit

Every listing is one of these two kinds, so there is no third type for skills. A developer who has written only skills still publishes them by placing them in a plugin bundle and submitting the bundle from its GitHub repository.